**Spotting product launches that need legal review**

Finding upcoming launches that call for legal review means watching the product roadmap or launch tracker, in Jira, Linear or Asana. One Anthropic template does this with the worker subagents tracker-reader, risk-classifier and memo-writer. The number of weeks to look ahead is set in the steering event, the message sent to direct the agent's session:

```
Scan tracker for launches in next <N> weeks
```

In anthropics/claude-for-legal, the Claude Managed Agent template for this job matches the product-legal plugin and is named `launch-radar`.